**Four things to audit before switching to `claude-mythos-5-2`**

Does the code force a tool with `tool_choice` `any` or `tool`? Does it edit earlier conversation turns? Does it declare `computer_20251124` outside Amazon Bedrock? Does it use the beta advisor tool with an advisor other than Claude Fable 5.2 or Claude Mythos 5.2? Each pattern breaks on Claude Mythos 5.2. The fixes are `auto` with an instruction, append-only history so thinking blocks stay valid, `computer_toolset_20260801`, and one of those two advisors. The list carries over as written from the Claude Fable 5 to Claude Fable 5.2 migration to the Claude Mythos 5 to Claude Mythos 5.2 migration.